**Tumblr, Slack, DEV, Pixelfed: can A1 Lane post there?**

Yes, according to the A1 Lane plugin's Claude marketplace listing, which says that it also connects these four for posting from AI. Three of them carry a qualifier. DEV is labeled unofficial, while Slack and Pixelfed are each labeled limited. Tumblr is the only one of the four with no label. These connections come in addition to the platforms that the listing names first, such as YouTube, X, Threads and Mastodon. A1 Lane itself is a plugin for drafting, scheduling and publishing social posts and videos, with a delivery receipt for every destination.